# Troubleshooting: the Projects item is missing

**Symptom.** You want to use Projects, the Claude Code feature in which Claude coordinates related tasks as parallel threads from one conversation, but you can't find it or you get an error message.

**Check the plan and the location first.** Projects are in public beta on Pro, Max, Ultra, Team, and Enterprise plans. Look for **Projects** in the sidebar at claude.ai/code or in the desktop app's Code tab. If neither shows it, open the **More** menu and look through the tabs in **Your library**.

**If it is still missing, the next step depends on your plan or seat.**

| Plan or seat | What you see | What it means or what to do |
|---|---|---|
| Pro, Max, Ultra | No **Projects** item | Anthropic might not have turned Projects on for your account. |
| Team, Enterprise | No **Projects** item | Ask an Owner to turn Projects on. |
| Team, Enterprise | "Project coordinator is off for your organization" | Ask an Owner to turn Projects on. |
| Team, Enterprise | "Projects aren't available to you right now" | Ask an Owner to turn Projects on. |
| Team, Enterprise, on a custom role | Any of the three cases above | Ask the Owner to check the permissions your role needs. |
| Enterprise Standard and Chat seats | No Code tab | Select **Projects** in the sidebar at claude.ai. |

**About the last row.** A missing Code tab is expected on Enterprise Standard and Chat seats, because those seats don't include Claude Code. Their way in is the sidebar at claude.ai, not the one at claude.ai/code.